**How a script could confirm its own call**

A confirmation step protects nothing if the script that made the call can also answer it. That becomes possible in Claude Managed Agents (beta, header `managed-agents-2026-04-01`) with async tools, where scripts make the agent's tool calls, because every credential available to a script's calls is one the script can act with. Two credentials that enable such self-confirmation, and that you should therefore withhold from the agent, are a Claude API access token and a Developer API key.